**Can I still force a tool call on Claude Sonnet 5.6? I assumed `tool_choice: any` works on every model.**

It doesn't work on this one. Claude Sonnet 5.6 has no support for forced tool use, so a `tool_choice` whose type is `any` or `tool` gets a 400 error from the Messages API:

```text
tool_choice: type "tool" and "any" are not supported for this model.
```

The token counting endpoint rejects those types too, so check any code that counts tokens before sending a request. You'll hit this breaking change when migrating from Claude Sonnet 5, Sonnet 4.6, Sonnet 4.5, Sonnet 4, Haiku 5.5 or Haiku 4.5. Switch to `tool_choice: {"type": "auto"}` and tell the model in the prompt when to call the tool.